Which parts of a patch-review agent need attention when it goes from Claude Mythos 5 to Claude Mythos 5.2? Its maintainer, at a verified organization with confirmed access, can search the Messages API code for four things. All four also apply to the Claude Fable 5 to Claude Fable 5.2 upgrade.

1. **Forced tool choice.** `tool_choice` of type `any` or `tool` returns a 400 error.
2. **Edited history.** Changing earlier turns invalidates the `thinking` blocks that follow them, so history stays append-only.
3. **Computer use.** `computer_20251124` returns a 400 error everywhere except Amazon Bedrock, and the `computer_toolset_20260801` toolset replaces it.
4. **Advisor.** With the advisor tool, which is in beta, a Claude Mythos 5.2 executor (the model that consults the advisor) accepts only `claude-mythos-5-2` or `claude-fable-5-2` as the advisor's `model`.